# Briefing: Size Reductions That Do Not Work with the Zoom SDK

Four approaches to shrinking a mobile app are listed as not working in the SDK Size Optimization guide of the Zoom plugin for Claude (Anthropic's knowledge-work-plugins repository).

**Removing features.** Zoom does not provide modular downloads or any way to exclude a feature. Because everything is compiled together, neither screen sharing nor virtual background can be taken out. As of an August 2024 post on the Zoom Developer Forum, there were "no new updates regarding reducing size of SDK".

**Android Dynamic Feature Modules.** Zoom has confirmed that its SDK does not support them. Resource linking errors occur, and the app throws `Resources$NotFoundException` at runtime. Community workarounds are unsupported and may break.

**ProGuard/R8.** Support is incomplete. Even with Zoom's own rules in place, users report runtime crashes, and the guide says to use it at your own risk.

**iOS Bitcode.** Internal dependencies keep the Zoom SDK from supporting Bitcode, although Apple no longer requires it (Xcode 15+).

## A fallback when the size is prohibitive

An app can avoid embedding the SDK by deep linking, meaning it opens the meeting in the native Zoom app through a `zoomus://` URL. On Android:

```kotlin
val intent = Intent(Intent.ACTION_VIEW, 
    Uri.parse("zoomus://zoom.us/join?confno=$meetingNumber"))
startActivity(intent)
```

On iOS the same URL is passed to `UIApplication.shared.open(url)`. The SDK size impact is zero, but the user must have the Zoom app installed, and the experience is less integrated.